**I was told a Managed Agents session is locked to its agent's model, prompt and tools, so trying a different system prompt for one run means making a second agent. True?**

That's half right. In Claude Managed Agents, `model`, `system` and `tools` are set on the agent object, which you create in the Anthropic PHP SDK with the beta call `$client->beta->agents->create()`. A session isn't strictly bound to those values, though. It can override them by using the `agent_with_overrides` form of the `agent` parameter when it is created.

Such an override applies to that one session only, so you can try a different system prompt for a single run without creating another agent. An existing agent is still required, since overrides adjust a session's configuration and don't replace the step of creating the agent.